**Marketplaces page: enabling Sync automatically later**

**Marketplaces** in claude.ai **Organization settings** is where you open a plugin marketplace that your organization already syncs from a repository. To enable automatic sync after setup, open the marketplace there and turn on **Sync automatically**. If the marketplace shows **No webhook yet**, select **Configure webhook** and then **Enable webhook**. Automatic sync means the marketplace syncs when someone pushes to the repository's default branch.